A data engineer, Kwame, heard from a teammate about an add-on for Claude Code that the rest of the group already used. He wanted to see what he had installed, add the new one, and know whether it was working right away.

Claude Code calls these add-ons plugins, and `/plugin [subcommand]` manages them. With no argument it opens the plugin menu. A subcommand such as `list`, `install`, `enable`, or `disable` acts directly:

```
/plugin
/plugin list
```

After installing, Kwame should read the install summary. Claude Code can activate a plugin during the install, and the summary tells him whether that happened or whether he needs to run `/reload-plugins`, the command that reloads active plugins to apply pending changes without a restart.